# Pull request: run read-only Claude tool calls concurrently (Python)

**Summary.** Our support agent uses the Claude API through the Python SDK. Claude can place several `tool_use` blocks (requests to run a tool) in one turn, and until now we awaited each call before starting the next. This change overlaps the calls that only read data.

**Change.** `run_tool` is our own coroutine and `READ_ONLY` is our own set of tool names.

```python
tool_uses = [block for block in response.content if block.type == "tool_use"]
reads = [t for t in tool_uses if t.name in READ_ONLY]
writes = [t for t in tool_uses if t.name not in READ_ONLY]

outputs = await asyncio.gather(*(run_tool(t.name, t.input) for t in reads))
done = list(zip(reads, outputs))
for t in writes:
    done.append((t, await run_tool(t.name, t.input)))

tool_results = [
    {"type": "tool_result", "tool_use_id": t.id, "content": out} for t, out in done
]
```

The first line pulls the calls out of the response. Each block supplies `name` for dispatch, `input` for arguments, and `id` for the result's `tool_use_id`. We also log `len(tool_uses) > 1` to count turns with parallel calls.

**Why split the batch.** Concurrency through `asyncio.gather` (or `Promise.all`) lowers latency and is usually safe when operations are independent and read-only. Tools that cause side effects, share state, or depend on order might be better run sequentially, so ticket updates stay in a plain loop. Reviewers should confirm that nothing in `READ_ONLY` depends on the outcome of a write in the same turn.

**Unchanged.** Two formatting rules keep parallel tool use working, and both still hold. All results travel in a single user message, and no text comes ahead of them. If we later add a note to that message, it goes after the last `tool_result` block.